**`name` of a Claude API federation rule**

The `name` field identifies a Claude API federation rule with an admin-chosen slug made of lowercase letters, digits and hyphens. Its length runs from 1 to 255 characters, and it must be unique within the organization. Sending `POST /v1/organizations/federation_rules` with a name that another rule already uses returns 409. A valid value looks like this:

```json
"name": "prod-deploy-pipeline"
```